# How to point a Claude API organization webhook endpoint at a new URL

This procedure uses curl and the beta Update Organization Webhook Endpoint operation. It applies to webhook endpoints owned by the organization. Anthropic must have turned the feature on for your organization, and organizations with HIPAA readiness enabled cannot use it.

1. Put the endpoint's ID in `$WEBHOOK_ENDPOINT_ID`. It fills the path parameter `webhook_endpoint_id`, a string with a maximum length of 2048.

2. Decide what to send. `url` is the HTTPS address that receives deliveries and must be at least 1 character long. While you are there, you can refresh `name`, a short label, and `description`, which holds notes about the endpoint.

3. Send the request with those fields in the JSON body:

```bash
curl https://api.anthropic.com/v1/organizations/webhooks/$WEBHOOK_ENDPOINT_ID \
    -H 'Content-Type: application/json' \
    -H 'anthropic-version: 2026-10-21' \
    -H 'anthropic-beta: webhooks-2026-10-07' \
    -H "Authorization: Bearer $ANTHROPIC_API_KEY" \
    -d '{
      "url": "https://example.com/hooks/new",
      "name": "ops-receiver",
      "description": "Moved to the new receiver"
    }'
```

The `anthropic-beta` line is mandatory, and leaving it out produces a `404`. The call is a `POST` to `/v1/organizations/webhooks/{webhook_endpoint_id}`. Because `enabled_events` and `state` are not in the body, the event types and the enabled or disabled state stay as they were.

4. Read the 200 response. It is a `BetaOrganizationWebhookEndpoint` object whose fields are `id`, `created_at`, `description`, `disabled_reason`, `enabled_events`, `name`, `state`, `updated_at` and `url`. Confirm that `url` shows the new address. If `state` reads `"disabled"`, nothing is being delivered, and a further update with `{"state": "enabled"}` is needed to resume deliveries.